**Q: My Zoom MCP calls from Claude return `-32001` with "Invalid access token". That can only mean my token expired, right?**

No, expiry is one of four listed causes. According to the MCP error reference in the partner-built Zoom plugin (anthropics/knowledge-work-plugins, `zoom-mcp` skill), `-32001` with the message `Invalid access token` means the token is expired, revoked, malformed, or missing required scopes, the permissions granted to the token. A token that has not expired can therefore still be rejected. The listed fix has two parts: refresh the token, and verify that it carries the MCP-specific scopes that the Zoom MCP tools need.